`POST /v1/organizations/spend_limits` and `POST /v1/organizations/spend_limit_increase_requests/{id}/approve` write the same per-user spend limit row in the Spend Limits API, which only Claude Enterprise organizations can use. They differ in what happens to an increase request, the record created when a member clicks **Request more usage** in claude.ai. Setting the limit directly does not transition a `pending` request. The approve endpoint writes the new limit and also moves the request to `approved`, which makes it the endpoint for granting a request. Each call needs an Enterprise Admin API key with the `write:spend_limits` scope.